**I know the Claude Fable 5.1 rules for preserved thinking well. How much do I have to relearn for Claude Fable 5.2 and Claude Mythos 5.2?**

For the prefix check, which verifies that nothing before a replayed `thinking` block was edited, you relearn one thing. The 5.2 models follow the Claude Fable 5.1 rules except when `prefix_mismatch_behavior` is left unset. On Claude Fable 5.1, an edited history with the field unset might produce a 400, but that outcome isn't certain. On Claude Fable 5.2 and Claude Mythos 5.2 it is certain: the check is enforced for every account, no record-only mode exists, and the edited request is rejected. The explicit settings carry over, so `"error"` still means a 400 and `"drop_block"` still drops the mismatched blocks.